Compaction in Claude Managed Agents (beta), which compacts a session's history to fit the context window, covers one more model than threshold compaction on the Messages API. On the Claude API, Claude Platform on AWS and Claude Models on Google Cloud (Anthropic managed), Managed Agents supports every model that the same platform supports through the Messages API, plus Claude Haiku 4.5. The Messages API model lists for threshold compaction leave Claude Haiku 4.5 out.